Working from a café, the maintainer of a genealogy research app runs her usual script to look at the company's permitted networks for Claude and gets a 403. She moves the script into a Claude sandbox that has restricted network access and gets a 403 again. The two refusals from the Admin API's IP allowlist endpoints (beta, header `anthropic-beta: admin-ip-allowlist-2026-10-22`) have different codes in `error.details.error_code`.

The café request returned `ip_not_in_allowed_range`: the allowlist is on, and the café's address isn't on it. She needs to send the request from a listed address. If the range covering her address had only just been added, the answer would be to try again later.

The sandbox request returned `sandbox_egress_restricted`, which means that it came from a Claude sandbox with restricted network access. The call has to be sent from outside the sandbox.